**The Beta Skills API of the Claude API: Collections and Their Paths**

The Claude API includes a Skills API in beta. It works with two kinds of resource: skills, and the versions that belong to each skill. An endpoint in this API is a pairing of an HTTP method with a path, and a name in curly braces, such as `{skill_id}`, is a placeholder for a real identifier.

Four endpoints act at the level of skills:

| Endpoint | Method | Path |
|---|---|---|
| Create Skill | POST | `/v1/skills` |
| List Skills | GET | `/v1/skills` |
| Get Skill | GET | `/v1/skills/{skill_id}` |
| Delete Skill | DELETE | `/v1/skills/{skill_id}` |

The first two rows share one path. The method alone tells them apart: a POST request to `/v1/skills` creates a skill, while a GET request to `/v1/skills` lists skills.

Versions follow the same arrangement one level down. They are nested beneath the skill that owns them, at `/v1/skills/{skill_id}/versions`, so a skill's identifier is part of every version path. Sending POST to that path is the Create Skill Version operation, and sending GET to it is List Skill Versions, which lists the versions of that one skill.

The API therefore has two collection paths, meaning paths that name a group of items instead of a single item. One is `/v1/skills` and the other is `/v1/skills/{skill_id}/versions`. On both of them, POST adds a new member and GET lists the members.